On his second day as an intern at a property management firm, Kofi is asked to write a JavaScript script that talks to Claude through AWS Bedrock. He has installed `@anthropic-ai/bedrock-sdk` and is looking at an empty file, not knowing what to import or which object sends the requests.

In the Anthropic SDK for AWS Bedrock, that object is an instance of the client class `AnthropicBedrock`. It is a named export, so the import uses braces, and the client is created with `new`:

```js
import { AnthropicBedrock } from '@anthropic-ai/bedrock-sdk';

const client = new AnthropicBedrock();
```

Kofi then sends messages with `client.messages.create`. One condition applies to the empty constructor call: it assumes AWS credentials are already set up in a way the AWS Node SDK recognises, typically a shared `~/.aws/credentials` file or the `AWS_ACCESS_KEY_ID` and `AWS_SECRET_ACCESS_KEY` environment variables.